The `/workflows` command in Claude Code opens the progress view of a workflow run, a script orchestrating many subagents in the background:

```text
/workflows
```

If a list of runs appears instead, the user selects a run and presses Enter. The view shows each phase with its agent count, and drilling into a phase shows its agents and what each one found. Dynamic workflows are available on all paid plans (enabled in `/config` on Pro), with Anthropic API access, and on Amazon Bedrock, Google Cloud's Agent Platform and Microsoft Foundry.